A font marketplace finds that its database sometimes returns a row for an email address that is only similar to the one searched for. That matters now that designers with existing accounts are logging in through Claude for the first time.

In Sign in with Claude, a beta service, an ID token with a new `sub` (the person's identifier for this app) leads to a check for an account with the same address. The check has two stages. First, the back end looks up accounts by the token's `email` claim, ignoring case. Second, its own code compares each returned address with the claim, lowercasing only A to Z and requiring identical whole addresses.

Stage two exists because the database might match addresses that aren't the same, which could let a designer into another person's account. An account whose address differs doesn't have the user's address and stays unchanged.